An estimator keeps a spreadsheet listing the steps each part goes through and how long each should take. His latest copy lost the column showing where each step runs, and he wonders whether it will load anyway.

It will not. The data-consolidate skill in the Claude for Manufacturing plugin recognizes two kinds of file by header:

- A routing carries part, operation sequence, work center and a setup and run standard.
- An operation actuals file carries a production work order, an operation and the hours booked against it.

The exact signatures are in `reference/join-keys.md`, under *Routings and operation actuals*. A file that looks like either kind but misses a signature column counts as unrecognized. Claude names it and does not load it with the gap filled. The estimator's sheet, which lacks its work center column, would be named as unrecognized.